**Once prompt caching is on, is there anything left to gain from shrinking what I send?**

Yes, roughly a fifth to a quarter of the remaining bill in Anthropic's test. Anthropic ran an agent that triages 20 issues, plus a long variant of that job, on Claude Sonnet 5 on August 19, 2026. Each setting got three runs, and thinking stayed at the model's default. Input trimming in this test meant two things: resizing images and using tool search.

With prompt caching alone, the 20-issue job cost $0.57 USD a run. Adding input trimming brought it to $0.42 USD, a 26% cut. The long variant fell from $1.38 USD to $1.09 USD, or 21%. Each figure is the mean of the three runs at Claude Sonnet 5's list prices.